Anyone matching a Zoom API to the classic OAuth scope associated with it can look it up inside the Zoom plugin for Claude, a partner-built plugin for planning, building and debugging Zoom integrations. The plugin carries a scope-by-scope list, with associated APIs under each scope, that cites https://developers.zoom.us/docs/integrations/oauth-scopes/. In Anthropic's knowledge-work-plugins repository on GitHub, that list sits under `partner-built/zoom-plugin`, in the file `skills/oauth/references/classic-scopes.md`.